**SDK won't send my long non-streaming request**

*I don't need live output. I want one big report back as a single object, so I set a very high `max_tokens` and skipped streaming. The Claude SDK refuses the call. Is there a way around it?*

Yes: stream the request, then collect the final message with the SDK's helper. You end up with one complete message and don't have to display anything along the way.

The refusal comes from the SDK, which can decline a non-streaming request that could run longer than 10 minutes. A large `max_tokens` value is what makes a request look that long. The threshold is given per SDK, so check the one for the language you use.